**What is Aleph in the Claude Marketplace? I saw the name among the plugins and have no idea what it's for.**

Aleph is a finance plugin listed in the Claude Marketplace on claude.com, at claude.com/marketplace/plugins/aleph. Its tagline is "Ask, analyze, act on FP&A data", where FP&A stands for financial planning and analysis. The listing's opening line describes its job directly: "Aleph connects Claude to your live finance data." In practice, the listing presents it as a way for someone working in Claude to put questions to current finance data, analyze that data and act on it. The page has an "Add to Claude" link, and it says Aleph works in Claude and in Claude for Excel.